**Keeping the set of memory-capped processes stable in Claude Code**

Which other processes count against Claude Code's tool memory cap on Linux and WSL, besides Bash, PowerShell, and Monitor commands, is not fixed by default. Without your own setting, the choice comes from server-delivered Anthropic configuration, and it may differ later on. For a set that doesn't change, list the exempt kinds yourself in `CLAUDE_CODE_TOOL_MEMORY_CGROUP_EXCLUDE`, available in v2.1.246 or later. This example exempts local MCP servers and child Claude Code processes:

```bash
export CLAUDE_CODE_TOOL_MEMORY_CGROUP_EXCLUDE=mcp,agent
```